**"Not signed in to Claude. Run /login first."**

"Not signed in to Claude. Run /login first." is the reply from `/web-setup`, the Claude Code CLI command that connects GitHub for cloud sessions, when the CLI has no valid claude.ai sign-in. An expired earlier sign-in can also produce it. Sign in with your claude.ai account, then retry, entering both commands in the Claude Code CLI:

```text
/login
/web-setup
```